**Q: Can Claude Code upload a PDF from my machine to a connected app, like my ticket tracker? How big can it be?**

Yes, if the app's claude.ai connector supports file transfers, a feature that is in beta. Ask Claude in plain language and name the file:

```text
Attach ./reports/q3-summary.pdf to the ticket I opened today
```

If a permission prompt appears, approve it. Files can be up to 499 MiB. The feature also has requirements for the session type, Claude Code version, settings and connector, and on Team and Enterprise plans an Owner must turn on **File uploads to connectors**.